How little does it take to attach an uploaded PDF to a Claude Messages API request? Two fields are enough: the block's `type`, set to `"document"`, and a `source` that names the Claude Files API file by its ID.

```python
{"type": "document", "source": {"type": "file", "file_id": uploaded.id}}
```

`uploaded` is the object that `client.files.upload` returned in the Python SDK. A `title` may be supplied, and `citations` may be enabled, but leaving both out is valid. The Files API is out of beta (SDK 0.124.0 or later, no header) and isn't provided on Amazon Bedrock or Google Vertex AI.